# How to refresh integrations in the privacy-legal plugin

The privacy-legal plugin, part of Anthropic's anthropics/claude-for-legal repository, keeps a record of which connected tools it can use. When an MCP (Model Context Protocol) connector is added or removed, that record can be updated without going through the whole setup again.

**Step 1: run the command with the right flag.** The setup interview is started with `/privacy-legal:cold-start-interview`. It accepts `--redo`, which runs the interview again, and `--check-integrations`, which only re-probes integrations. For a connector change, use the second:

```
/privacy-legal:cold-start-interview --check-integrations
```

**Step 2: let the availability check run.** The command tests three kinds of integration: document storage, Slack and scheduled-tasks. It does not re-interview the user. The results are written to the `## Available integrations` section of `~/.claude/plugins/config/claude-for-legal/privacy-legal/CLAUDE.md`, the plugin's practice profile.

**Step 3: read the markers.** The cold-start-interview skill gives Claude a strict rule for reporting what it finds:

- ✓ may be reported only when an MCP tool call actually succeeded.
- ⚪ marks a connector that is configured but untested, and it comes with a one-line how-to for confirming it.

An entry in `.mcp.json` is never enough on its own to earn a ✓. The skill explains that reporting success from declarations alone "misleads users into thinking something is wired up when it isn't."

**Step 4: follow up on any ⚪.** A connector carrying that marker has not been shown to work. Its one-line how-to describes the way to confirm it.